**Q: I've tuned databases for years, so I'm skeptical. My understanding is that the CockroachDB plugin for Claude Code includes some kind of DBA agent and isn't only a way to run SQL. Is that correct?**

That is correct. In addition to its three core MCP tools, the CockroachDB plugin includes a specialized DBA (database administrator) agent. The plugin's marketplace listing describes the agent as having deep knowledge of CockroachDB distributed SQL internals, and it names four jobs for it: diagnosing performance issues, reviewing schema designs, analyzing query plans and planning multi-region deployments. The listing recommends the agent for autonomous deep-dive diagnostics, for example with the prompt "Diagnose why this query is slow".